Applications that switched thinking off on an older Claude model need a small edit before they call Claude Opus 5.6. This model keeps adaptive thinking on at all times, and a request that tries to disable it fails with a 400 error regardless of the effort level chosen. The value that triggers the failure is `thinking: {"type": "disabled"}`. The fix is to remove the field from the request: `thinking` in most SDK languages, or `Thinking` in C# and Go.